`external` and `internal` are two of the nested attributes of `items.inference_data_privacy.safeguards_storage` in the Anthropic Terraform provider's `anthropic_beta_workspaces` data source. Both describe where the data that Anthropic's safeguards systems retain for a Workspace goes. Under `external`, that data is sent to the External Storage named by `external_storage_id`. Under `internal`, there is no External Storage, and the data goes to Anthropic's storage or, on a cloud provider's platform, to that provider's storage.